**Q: Client secret or JWT for MCP machine-to-machine auth?**

Pick the JWT when you can. The OAuth Client Credentials extension for the Model Context Protocol (MCP) supports two credential formats. JWT Bearer Assertions, tokens that the client signs with its private key, are the recommended one. Client secrets, meaning a `client_id` paired with a `client_secret`, are supported for simpler deployments. Assertions are preferred for two reasons: they are short-lived, and the signing key never has to be transmitted. A client secret, by contrast, is a long-lived credential that the client sends to the authorization server's token endpoint, and anyone who obtains a leaked secret can authenticate as your application until it is rotated.